Grace, a freelance mobile developer, copies code from her editor into a chat window and copies the answers back. She has heard that Anthropic makes an app for coding work and would like a guided introduction: how to get it ready, what using it looks like and how to extend it.

The app is Claude Code, and Claude Academy covers it in the module "Anthropic apps - Claude Code and computer use", part of the course "Building with the Claude API". The module has four lessons: "Anthropic apps", "Claude Code setup", "Claude Code in action" and "Enhancements with MCP servers".

MCP stands for Model Context Protocol, which has its own module immediately before this one in the course, so Grace can look there first if the term is new. The Anthropic apps module lists no quiz.